Notion's External Agents feature was running mostly on automation three weeks after launch. Product manager Eric Liu told Anthropic that 90% of the turns with Claude agents in Notion were automations rather than direct chat, with triggers coming from a Notion page, a Slack message or a scheduled run. He also said the top workspaces used it for multiplayer workflows: such a workspace would have three or four agents running dozens of threads per day, mainly through automations.